**Quick check: one tool call plus adaptive thinking on the Claude API. Since it's only a single call, the thinking blocks can be ignored on the follow-up, right?**

No. The number of calls doesn't change the requirement. An application that pairs adaptive thinking with tool use on the Claude API has to pass the thinking blocks back correctly, and that holds for a lone tool call just as it does for several. Thinking blocks are where Claude's reasoning is available to your code, so plan for returning them even in the simplest flow. Anthropic's cookbook recipe "Use thinking with tools" covers both cases, one call and several, including how to hand the blocks back.